A ski resort's monitoring dashboard raises an alarm whenever the hourly snow-report agent starts more than a minute off its listed time. The alarm keeps going off, though the reports arrive.

The offset is intended. For a scheduled deployment in Claude Managed Agents (beta), which starts sessions on a cron schedule, the timestamps in `schedule.upcoming_runs_at` reflect the exact schedule configured. Actual execution applies jitter, a shift in start time that distributes load. The jitter is up to 15 percent of the interval between runs, with a minimum of 5 seconds and a maximum of 9 minutes.

For an hourly schedule, 15 percent of 60 minutes is 9 minutes, so the developer widens the alarm's tolerance to cover that. A daily or weekly schedule stays within the same 9-minute maximum.